**Do I have to deliver the slow tool's output before the turn ends?**

*My worry is that once Claude replies to the user, the unfinished call gets dropped and I need to start over.*

There's no such deadline. With async tools on the Claude Messages API, a call whose first `tool_result` had `status: "running"` outlives the turn. A supported model such as Claude Opus 5 may end its turn to answer the user, or it may call the wait tool, which your application declares and answers, when it has nothing left to do. Neither event ends the call. It keeps running until your application delivers the outcome in a later message, as a `tool_result` block without `status: "running"`.